**Q: We create Zoom meetings all day, and I'd love to register a webhook for just one meeting at the moment it's scheduled. Can I do that on the fly?**

No. The Zoom plugin for Claude warns in its guide "Retrieve Meeting Details and Subscribe to Events": "You cannot dynamically subscribe to webhooks/WebSockets for a single meeting". Both kinds of subscription are configured at app creation time in the Zoom Marketplace portal, and they receive events for all meetings in the account. To follow one meeting, your code filters the incoming events by meeting ID and processes only those that match the meetings you care about.